**How to turn off individual Claude Code reporting services on the Claude API**

When Claude Code connects through the Claude API, each reporting service has its own environment variable, so one service can be disabled while the others keep running.

1. **Usage metrics.** These cover latency, reliability and usage patterns, and they are on by default. Set `DISABLE_TELEMETRY=1` to stop them. This variable also disables feature-flag evaluation, which can make Remote Control unavailable.
2. **Error reports.** These contain error messages and stack traces from Claude Code's own internals. They are on for Pro, Max and Ultra sign-ins on Claude Code v2.1.198 or later, provided that the connection goes directly to the Claude API and the organization has no zero data retention or HIPAA agreement. Otherwise they are off. Set `DISABLE_ERROR_REPORTING=1` to stop them.
3. **`/feedback` reports.** The `/feedback` command sends a copy of the conversation history, including code, to Anthropic, and it is enabled by default. Set `DISABLE_FEEDBACK_COMMAND=1` to disable it.
4. **Session quality surveys.** The "How is Claude doing this session?" prompt is on by default. Set `CLAUDE_CODE_DISABLE_FEEDBACK_SURVEY=1` to remove it. The same default and the same variable apply on Google Cloud's Agent Platform, Amazon Bedrock, Microsoft Foundry and Claude Platform on AWS.

In a shell, disabling all four looks like this:

```bash
export DISABLE_TELEMETRY=1
export DISABLE_ERROR_REPORTING=1
export DISABLE_FEEDBACK_COMMAND=1
export CLAUDE_CODE_DISABLE_FEEDBACK_SURVEY=1
```

Exporting in the shell is one option. Every one of these variables can also be checked into Claude Code's `settings.json` file.